Aptus.AI - NextOS, a legal research plugin in the Claude marketplace, delivers every answer as a report written in the user's language, which may be Italian, English or French. The report sets out what each source provides and includes short verbatim quotations. It also states the in-force status of the act and gives a link to the full text on the Aptus.AI platform.